Chidi updates Claude Code and finds a plugin error he has never seen, `skills path couldn't be checked`, although he changed nothing in the plugin. A teammate on an older install sees no error with the same plugin, yet its skills don't appear for her either.

The version explains the difference. Before v2.1.265, Claude Code treated a default component folder that it couldn't check as absent. It loaded the plugin without that component and showed no error. From v2.1.265 on, the failure is reported, with the path and the operating system's code, such as `ELOOP`, `EIO`, `ESTALE` or `EACCES`. The fault in Chidi's folder can therefore be older than the update. He fixes the cause that the code indicates, then runs `/reload-plugins` or restarts Claude Code.